# How to Share Simple State in a Zoom App with SDK Messaging

SDK messaging is the lowest-complexity way to synchronize state between participants in a collaborative Zoom App, according to the Collaborative Apps guide in the Zoom plugin from Anthropic's knowledge-work-plugins repository. It suits simple state, with counters and toggles as the guide's examples, and it works without a server for state sync. Two Zoom Apps SDK calls carry the pattern: connect() and postMessage().

The guide names zoom-apps-sdk, covering Collaborate Mode and App Communication, as the primary plugin skill for collaborative apps. Authentication comes from a second skill, oauth, which follows zoom-apps-sdk in the guide's skill chain.

**Step 1: Connect.** Await the connection before sending anything.

```javascript
await zoomSdk.connect();
```

**Step 2: Send a change.** Serialize the state change with `JSON.stringify` and pass it as the `payload` of `postMessage`. This example sends a vote for option A.

```javascript
await zoomSdk.postMessage({
  payload: JSON.stringify({ type: 'vote', option: 'A' })
});
```

**Step 3: Receive changes.** Register a listener for the `onMessage` event. The handler turns `event.payload` back into an object with `JSON.parse` and hands the result to the function that applies it.

```javascript
zoomSdk.addEventListener('onMessage', (event) => {
  const data = JSON.parse(event.payload);
  applyChange(data);
});
```

Sending and receiving mirror each other: `JSON.stringify` encodes the change on the way out, and `JSON.parse` decodes it on the way in.